A hobbyist building a small puzzle game has no budget and wants to know whether he must pay to put a pixel-style typeface into it and tweak a few letters. The font he has in mind, Pixelify Sans, is listed in the THIRD_PARTY_NOTICES.md file of Anthropic's anthropics/skills repository under the SIL Open Font License 1.1. That license grants permission, free of charge, to any person obtaining a copy of the Font Software, meaning the files released under it. He may use, study, copy, merge, embed, modify, redistribute and sell both modified and unmodified copies. The grant is subject to five conditions, which cover selling the font by itself, including the notice and license, reserved names, use of the authors' names in promotion, and distribution under other licenses.